**How is the math-olympiad presentation agent supposed to spot a construction that is stronger than it needs to be?**

By comparing what a step proves with what the following step uses. In the presentation guide of Anthropic's math-olympiad skill, `presentation_prompts.md`, this anti-pattern is named an "overkill construction", and its tell is that "the bound you prove is parametrically stronger than what the next line consumes." The agent, which polishes proofs that have already passed verification, should weaken the bound until it is tight. The guide's prompt offers a matching case: when a double exponential works but a linear function also works, the linear one should be used.